**Two ways to see people at an account: `topContacts` and the Contact query**

The account-research skill in the Common Room plugin has Claude use two sources of people data, each for a different purpose.

| | `topContacts` | Contact query |
|---|---|---|
| What it is | A property of the Organization (the company record) | A second commonroom_list_objects call, on Contact, with `companyWebsite` `eq` the domain |
| Size | Up to 5 people | Limit of 5–10 |
| Data | Names and titles, no scores | `title`, `leadScores`, `jobChangeDate`, `previousCompany`, `recentActivities` |
| Former employees | Can still be listed | Not returned; current employees only |
| Use | Quick "who's there" and departure check | The ranked contact list |

The Contact query is sorted descending by a contact lead score, an `ls_*` field, where the workspace has one, and otherwise by `latest_activity`. Claude is told to check the LeadScore list when choosing the score, because organization scores also appear there.

Arrivals show up in the Contact query: anyone with a recent `jobChangeDate` is flagged as new. Departures come from the gap between the two lists. For each `topContacts` entry that the Contact query did not return, Claude fetches `currentCompany`. A person now at another company has left and is flagged, especially a former champion.

A full overview adds a third view of job movement. Claude calls commonroom_list_objects on Activity with `organizationId`, sorted by `activityTime` descending, with a limit of 15. `EmploymentStarted` entries there show contacts taking new roles. If the previous role at this company has no `finishedAt`, the new role may be a side role rather than a departure, and Claude is told to say which the data shows.